`engagementId` is the key by which a Zoom Contact Center app stores drafts and workflow state under the pattern recommended by the Zoom plugin in Anthropic's knowledge-work-plugins repository. When a context switch occurs, such as an agent moving to another active engagement, the app loads the state of the target engagement. Once an engagement reaches its end state, the app finalizes or clears that engagement's data.